**Extension's installed. How do I start Claude Code in the terminal so it's connected to my browser?**

Add the `--chrome` flag when you launch the Claude Code CLI from your shell:

```bash
claude --chrome
```

That opens a session with Chrome connected through the Claude in Chrome extension. On your very first launch with Chrome, a dialog appears that introduces the integration and describes how site permissions work. Press Enter to move past it; it's shown only once.

From there, type a browser task at the prompt. This assumes the prerequisites are met: extension version 1.0.36 or later, a Pro, Max, Ultra, Team, or Enterprise plan, and a `/login` sign-in rather than an API key.